**I believed an MCP tunnel route to our authorization server would only pass the OAuth token and metadata paths that Claude needs. Is anything else visible?**

Everything on that address is. In a Claude Enterprise MCP tunnel, a route exposes each path on its internal host and port. For a route like this one, that covers whatever `sso.example.corp` serves on port 8443:

```yaml
routes:
  auth: https://sso.example.corp:8443
```

Claude isn't the only party with access either. Any process that can reach the tunnel's proxy can reach those paths too.

If you can, point the route at an address that serves only the OAuth endpoints, so that the other paths on your identity provider aren't behind the route.